After a code from Claude Code is entered on Microsoft's browser page, Claude Code asks the developer to confirm the sign-in. Seeing someone else's account means choosing "No, cancel", and so does seeing no account when the developer didn't type the code personally. Their own account, or no account with a self-entered code, allows "Yes, continue". The terminal command `claude auth login --organization-gateway` takes y plus Enter for yes and a bare Enter for no. This confirmation belongs to Enterprise Admin Console organizations whose Entra ID sign-in flow is `device-code` or empty.